While building a recipe-digitizing app in C#, a developer wants to send scanned cookbook PDFs to Claude. They paste in an upload snippet, but the compiler cannot find the types for the upload parameters or the result, and they are unsure which part of the client object handles stored documents.

The feature is the Claude Files API, which accepts uploads and returns an ID for each file. In the Anthropic C# SDK, its methods live under `client.Files`, and its types, including `FileUploadParams` and `FileMetadata`, come from the namespace `Anthropic.Models.Files`. Using `client.Files` needs SDK 12.41.0 or later and no beta header.

```csharp
using System.IO;
using Anthropic;
using Anthropic.Core;
using Anthropic.Models.Files;

AnthropicClient client = new();

FileMetadata meta = await client.Files.Upload(new FileUploadParams
{
    File = new BinaryContent
    {
        Stream = File.OpenRead("doc.pdf"),
        FileName = "doc.pdf",
        ContentType = new("application/pdf"),
    },
});
```